Turning a concern about AI into something a teacher can act on takes three written answers. What stays out of AI's hands? High-stakes evaluation, relational feedback and final judgment are sample answers. Where does AI help while not making the concern worse? It might support practice, exploring ideas or getting unstuck. What happens when the ethics of a use are unclear? These answers, phrased in the educator's own words, are the three ethical commitments drafted in the ethics exercise of AI Fluency for K-12 Educators, a Claude Academy course.